The Google Drive connector, which lets Claude search, read, and create files in a person's Drive, is offered on every Claude plan: Free, Pro, Max, Ultra, Team, and Enterprise. Team and Enterprise plans have an extra step. Google Drive stays out of a member's connector list until an Owner adds it for the organization. After the Owner has done so, each member connects their own Google account.